A long onboarding sequence can use up the time that a new user has to finish adding your connector, since Claude's authorization request lasts only 30 minutes. Whatever you ask of a person whose account was just created through sign-up with Claude (a beta feature) should therefore be short. It should also happen in the browser session that the person is already using. These rules govern your sign-up steps, which you show only if your product has them.